An insured who is 0% at fault does not get the fault-based deductible waiver on that fact alone in the desk_agent eval from anthropics/claude-cookbooks. The other carrier must also have accepted 100% liability. When no waiver under section 3.1 of the made-up Acme Insurance manual applies, the deductible comes off the vehicle amount, and the result is floored at zero. The rule is step 9.6, "Deductible", of the manual's desk settlement procedure for live calls.